**Writing error handling for my Admin API client. For sensitive actions, is there something more precise than the HTTP status to branch on?**

Yes, read `error.details.error_code` in the response. For sensitive actions in a Claude Console organization (requests that can change access, weaken protections or move data), two codes matter:

| Status | Code | Meaning | Fix |
| --- | --- | --- | --- |
| 403 | `api_key_sensitive_actions_disabled` | An API key was sent. | Send an access token and unset `ANTHROPIC_API_KEY`. |
| 400 | `cannot_remove_last_rbac_role` | The organization would have no admin left. | Make someone else an admin first. |

Handle the empty case too. A 400 with no code on a request about an admin means you should check the credential and sending address; if both qualify, the organization might not support managing admins through the API, so try the Claude Console.